**Q: We're setting up Claude for Manufacturing and our first batch of exports spans several production days. Will the dashboard trend start empty anyway, and what about days we only have part of?**

A: It won't start empty. When the first run's exports cover several production days, that run back-fills a record for each so the trend opens with history. A day counts as fully covered only if the planning, production output and downtime exports each hold that day and each export's window runs past the day's end. A partly covered day is still written, but as `data_complete: false` with its gaps named, so the trend shows a gap there rather than a low day.